ArchiveDeployment is a terminal operation on a scheduled deployment in Claude Managed Agents (beta). Once it is called, the cron schedule stops and the deployment becomes immutable.

```
POST /v1/deployments/{deployment_id}/archive
```

Because archiving is final, it does not suit a temporary halt. The reversible way to stop scheduled triggers is `POST /v1/deployments/{deployment_id}/pause`. In Python and TypeScript, archiving is `client.beta.deployments.archive`.